After clearing her account on a shared Linux server, a web developer named Priya noticed that a preview server she never started by hand was still running. The process listing she had used came back empty.

Priya had worked through Claude Desktop's SSH sessions, which run Claude Code on a remote machine. The command that lists Claude Code and Desktop's `server` helper on Linux or macOS, `pgrep -fl "$HOME/.claude/remote/"`, doesn't show programs that Claude Code left in the background. An empty result therefore doesn't mean that everything has stopped.

Once Claude Code and then the helper have ended, she looks for leftovers while logged in as herself:

```bash
ps -u "$(id -un)" -f
```

She reads through the output and ends any program that she recognizes as started by Claude Code, such as the preview server.